**Accepted, visible and still ignored**

A per-tool MCP setting can pass two apparent tests and do nothing: the request succeeds without an error, and the setting shows up when the agent is read. Neither proves a match in the Claude Managed Agents beta on Amazon Bedrock. If the `configs` entry (`Configs` in C# and Go) names no real tool, the intended tool runs on the toolset-wide settings in `default_config`, written `defaultConfig` in Java and PHP and `DefaultConfig` in C# and Go. The place to take exact names from is the AgentCore Gateway's tool list.